**Glossary: Claude Enterprise terms for blocking and auditing**

**Compliance API.** An Anthropic API that a Claude Enterprise organization calls to pull records for audit and export. The organization makes the request and Anthropic answers. It works after the fact and retrieves six kinds of data: activity, chats, files, projects, session transcripts, and users. Because it retrieves what has already happened, it is the wrong tool for stopping a prompt, and real-time blocking belongs to Inference hooks.

**Inference hooks.** A feature, available only to Claude Enterprise organizations, that asks the organization's AI security server for an allow or deny verdict before inference runs. A denied request never reaches the model. Claude Platform organizations (API access through the Platform) are out of scope, and the feature is not available on Amazon Bedrock or Google Cloud.

**AI security server.** The HTTPS service, operated by the organization or its security vendor, that receives Inference hooks requests and returns verdicts.

**Governed request.** An inference request behind a user's conversation or session. System prompts and tool definitions are never included in what the server receives.

**File checks (beta).** The part of Inference hooks that examines files that members upload on claude.ai. With **Check files** on, a `file` event fires before a covered file is stored. The server gets the file's details, and it gets the whole file if an Owner turns on **Send file content**. Coverage is partial: some uploads, and some other routes by which content reaches Claude, are not checked.

**Intended users.** Anthropic aims Inference hooks and the Compliance API at the same audience: the security, legal, and compliance teams of Claude Enterprise organizations.